**Outbound campaigns in the Zoom Contact Center API**

The partner-built Zoom plugin in the anthropics/knowledge-work-plugins repository includes a rest-api skill, and its `contact-center.md` reference inventories the Zoom Contact Center API by tag, a label that groups related operations. The Campaigns tag holds 21 operations. Every one of them sits under the prefix `/contact_center/outbound_campaign/`, and the next path segment names one of three resource families: `campaigns` for the outbound campaigns themselves, `contact_lists` for campaign contact lists and the contacts inside them, and `dnc_lists` for the phone numbers on DNC lists.

Campaigns follow a collection-and-item pattern. On the collection path `/contact_center/outbound_campaign/campaigns`, GET lists outbound campaigns (`listOutboundCampaigns`) and POST creates one (`createOutboundCampaign`). Adding a `{campaignId}` segment addresses one campaign, where GET retrieves it (`getOutboundCampaign`), PATCH updates it (`updateOutboundCampaign`) and DELETE deletes it (`deleteOutboundCampaign`).

Status changes have an endpoint of their own. A PATCH to `/contact_center/outbound_campaign/campaigns/{campaignId}/status` updates an outbound campaign's status, and its operation ID is `Updateanoutboundcampaignstatus`. This is a separate operation from the general `updateOutboundCampaign` PATCH, even though both use the same method.

The DNC family is the smallest, with three operations on one path, `/contact_center/outbound_campaign/dnc_lists/{dncListId}/phones`. GET lists a campaign DNC list's phone numbers (`listCampaignDncListPhones`), POST batch creates them (`batchCreateCampaignDncListPhones`), and DELETE batch deletes them (`batchDeleteCampaignDncListPhone`).

All paths are relative to the base URL `https://api.zoom.us/v2`. Scope names are defined per operation, so the exact scopes should be checked on the Zoom API Hub operation page before implementation.